Question editors at a trivia-game studio fix typos in the agent's saved notes by hand, and the developer's dashboard tracks which notes the agent opens. Now that the agent runs on the studio's own servers, everyone expects to rebuild both routines.

Neither needs rebuilding. For Claude Managed Agents (beta) sessions in self-hosted sandboxes, memory versions, redaction, and viewing or editing memories in the Claude Console work as they do for cloud sessions. Editors keep using the Console.

The agent works on memory store files with its ordinary file tools, and its memory reads and writes appear in the session's event stream as ordinary tool events, so the dashboard keeps reading those. What changes is who handles the files: the studio's worker downloads and syncs each store. A `write` event reflects the local copy, which the worker uploads afterward.